To validate an integration built with `@zoom/rivet`, a developer can check it against three samples and the package's own code, all under the `zoom` account on GitHub. The package source is in `zoom/rivet-javascript`. For samples, there is a server in `zoom/Rivet-Server-Sample`, an ISV starter in `zoom/isv-rivet-starter` and an app in `zoom/rivet-javascript-sample`. All four appear under "Important Links for Validation" in the Rivet Reference Map of the Zoom plugin's rivet-sdk skill.